**Q: We keep our books in Xero, not QuickBooks. My understanding is that business-pulse doesn't treat QuickBooks as the favored option. Is that right?**

That's right. In the business-pulse skill of Anthropic's Small Business plugin, the Cash & Finance section is fed by whichever ledger (accounting system) is connected, and MYOB, NetSuite, QuickBooks, Xero and Zoho Books are treated as peers. The skill's `data_sources.md` file lists the QuickBooks table first only because it is the longest, and the tables for the other four ledgers map the same metrics. Amounts in the section carry the business's currency code, and thresholds are expressed in that same currency.